The company where Ahmed works as a backend developer has standardized on an AI assistant from another vendor. He wants to take an Anthropic course on building with AI, but assumes the exercises will be useless without Claude and has been putting it off.

He can start the Claude Academy course AI Fluency for Builders with the assistant he already has. Learners are recommended to have access to an AI tool for hands-on practice, and any AI assistant will work. The examples in the course use Claude.ai, so Ahmed will see tasks demonstrated there and can try them in his own tool. His preparation is to keep an assistant available while he goes through the 9 lessons, which take about 3 hours. For deeper understanding of the foundational concepts, he should complete AI Fluency: Framework & Foundations beforehand.